**Q: We now have two connect tokens listed for the same MCP tunnel in Claude Enterprise. Our Owner wants to tidy up and revoke the older one today, though one of our clusters hasn't moved yet. Any harm?**

A: Yes: that cluster would lose its connection. An install of the tunnel stack disconnects when the token that it uses is revoked. Two active tokens are the expected state during a replacement, so leave the older one alone until the remaining cluster has been switched. Once no install uses it, the Owner can revoke it. This order is for a routine replacement. A token that leaked is handled through the leaked-credential response instead.